**The `mcp-tunnel` Secret and `data/` during a setup rerun**

The `mcp-tunnel` Secret on Helm and Argo CD, and the `data/` directory on Docker Compose, can hold a certificate authority (CA) that is already on a Claude Enterprise MCP tunnel. Setup keeps such a CA. For that reason, leave the Secret or the directory in place when running setup again. On an install with another install name, read that name in place of `mcp-tunnel`.